The word "Legacy" beside Claude Fable 5.1 worries a volunteer who maintains a public library's book-recommendation kiosk. He finds a page titled "Model deprecations" and closes it, reasoning that a model which still answers requests would not be listed there. Then he goes looking for some other tracker for older Fable releases.

He closed the right page. On Claude Platform, "Model deprecations" gives lifecycle status and retirement commitments for every Claude model, and Claude Fable 5.1 (`claude-fable-5-1`) is one of them. The address is https://platform.claude.com/docs/en/about-claude/model-deprecations.

His kiosk can keep running for now. Claude Fable 5.1 is still available, its status is Active (legacy), and its retirement comes not sooner than September 1, 2027. If he later moves to Claude Fable 5.2, the current Fable model, the same page covers that model as well.